**Memory versions on Amazon Bedrock: when one is added**

A memory version, in the beta Claude API on Amazon Bedrock, is one entry in a memory's history that records a single change and who made it. Every change to a memory in a memory store adds one version. The route of the change makes no difference: a change that came through the API adds a version, and so does a change that came through a memory tool. An individual version is fetched with the Retrieve a Memory Version endpoint.